**Telling thread, session and agent IDs apart**

*I've got a pile of IDs in my logs from Managed Agents on Bedrock and I keep mixing them up. Which is which?*

The prefixes help. In the example response of the Get Session Thread (Amazon Bedrock) endpoint, part of the Claude API's beta Managed Agents interface, each kind of ID begins differently:

- The thread's `id` begins with `sthr_`, as in `sthr_011CZkZVWa6oJjw1rgXZpnBt`.
- The `session_id` begins with `sesn_`, as in `sesn_011CZkZAtmR3yMPDzynEDxu7`.
- The `agent.id` begins with `agent_`, as in `agent_011CZkYqphY8vELVzwCUpqiQ`.

When you call `GET /anthropic/v1/sessions/{session_id}/threads/{thread_id}`, the session's ID goes first in the path and the thread's ID goes last.